Your own MCP server is the alternative to the `web_search` and `web_fetch` tools on a self-hosted Claude Managed Agents server. It is the right way to give agents web access when search queries and URLs have to remain under your control. The built-in web tools don't fit that requirement, because they run through the inference provider, and queries and URLs can carry session text to the provider's search service and to the sites being read.